While building a solar-panel cleaning scheduler, a developer sees weather lookups from Claude rejected by the app's validator: some lack a place, and others name an unsupported temperature unit.

An invalid call usually means that Claude didn't have enough information to use the tool. The Claude API offers two measures. During development, write more detailed `description` values in the tool definition. Then add `"strict": true` to turn on strict tool use, which makes each completed call match the tool's `input_schema`:

```json
{
  "name": "get_weather",
  "description": "Gets the current weather for one city. Use it before scheduling a cleaning visit. It does not return forecasts.",
  "strict": true,
  "input_schema": {
    "type": "object",
    "properties": {
      "location": { "type": "string", "description": "The city and state, e.g. San Francisco, CA" },
      "unit": { "type": "string", "enum": ["celsius", "fahrenheit"] }
    },
    "required": ["location"],
    "additionalProperties": false
  }
}
```

The description supplies the missing information, and strict tool use governs the shape of each completed call.